Kenji runs IT operations for a retailer with many company computers. He cannot say right now which machines are missing updates or are set up wrongly, and he wants to see and correct that as it happens.

Tanium Cloud is aimed at this problem. Anthropic's announcement of November 4, 2026 lists it among the new security products on Claude Marketplace, where teams find partner tools and services to help them get more from Claude. Anthropic describes Tanium Cloud as giving teams real-time visibility and control across their endpoints, meaning the devices they manage.

The product helps IT and security teams find and fix three kinds of trouble: vulnerabilities, misconfigurations and missing patches. Kenji's missing updates and bad settings match the last two. He can browse to Tanium's listing on Claude Marketplace and request to buy there.